An IT technician, Greta, needs the SIP dial-in address and passcode for a video session in her company's Zoom-based app. Since she is only fetching information, she writes the request as a GET.

That method does not match the Zoom Video SDK API. According to the Zoom plugin's Video SDK API reference, a session's SIP URI with passcode is obtained with POST:

```
POST /videosdk/sessions/{sessionId}/sip_dialing
```

The naming makes the mistake easy. The summary reads "Get a session SIP URI with passcode" and the operation ID is `GetASessionSIPURIWithPasscode`, both starting with "Get", yet POST is the only method listed for the `sip_dialing` path. The reference's methods are generated from the official Zoom API Hub `paths` object. Greta changes her request to POST, fills in the `sessionId`, and prefixes the path with the base URL `https://api.zoom.us/v2`.